Kenji maintains an open-source library and has a release coming up. He would like help working out how its parts relate, but he worries that a connected tool might rewrite his code while he is only asking questions.

The Claude Marketplace listing for the Graphify plugin addresses this directly: "Tools do not edit source files." Graphify connects Claude to indexed repositories so that a user can find definitions, inspect callers and callees, trace paths and investigate the likely impact of a change. According to the listing, none of its tools modifies the source code.

The statement is specifically about source files. Other state can change: Kenji can save notes to Graphify's repository memory, selecting a workspace can change his account default, and some queries can save their intent as memory when trail capture is enabled.